**Two ways thinking affects context**

Thinking, Claude's reasoning before an answer on the Claude API, affects context in two ways. First, it counts against the context window. Second, which thinking blocks from earlier turns are kept depends on the Claude model in use. The visible text is a poor measure of how much thinking took place, because a response shows a summary or nothing while output tokens count the full thinking. The field `usage.output_tokens_details.thinking_tokens` reports the share of output tokens that went to thinking.